A change with a small measured effect and no influence on the second wait is the first thing to go when a measured latency search on a Claude API workload lacks the budget for every combination of changes. Changes with the largest effects stay, and so does any change that shifted the second wait. Only after changes are trimmed does the search remove model, effort and thinking configurations, preserving the best at no more than today's cost and the best within the cost limit. That sequence is the cutting order for combinations.